**HTTP 403 from a proxy during MCP startup in Claude Code**

HTTP 403 is the status a network proxy returns when it blocks a request, including a connection from Claude Code to an MCP (Model Context Protocol) server. Claude Code 2.1.290, released October 5, 2026, improved how MCP startup handles that response behind a proxy. A server blocked with 403 was no longer retried three times, as it had been in earlier versions.